**Q: I built a `[]anthropic.ToolParam` and want to hand it straight to `Tools` in the Anthropic Go SDK. Is that the expected type?**

Not quite: the `Tools` field of `anthropic.MessageNewParams` takes `[]anthropic.ToolUnionParam`. You define each tool (a function that Claude can ask your code to run) as an `anthropic.ToolParam`, then wrap a pointer to it in `OfTool`:

```go
toolParams := []anthropic.ToolParam{
	{
		Name:        "get_coordinates",
		Description: anthropic.String("Accepts a place as an address, then returns the latitude and longitude coordinates."),
		InputSchema: GetCoordinatesInputSchema,
	},
}
tools := make([]anthropic.ToolUnionParam, len(toolParams))
for i, toolParam := range toolParams {
	tools[i] = anthropic.ToolUnionParam{OfTool: &toolParam}
}
```

Pass `Tools: tools` in the request. `Name` is a plain string, `Description` goes through `anthropic.String`, and `GetCoordinatesInputSchema` is an `anthropic.ToolInputSchemaParam` that you define to describe the tool's input.